**Writing the triage instruction for Claude Tag in our escalations channel. What should go in it?**

State plainly that only a P1 should mention a person. Claude Tag mentions people only when your instructions say to, so this line decides who gets paged and when. Next, check whether the channel's history already shows your severity levels, the owners of each kind of escalation and your P1 contact. Anything missing from the history belongs in the instruction. You send the message once in the escalations channel, and from then on Claude assigns a severity and an owner to each new escalation in its thread.